**The `content` and `filename` fields of a project document**

`content` and `filename` are two string fields returned by Get project document content (`GET /v1/compliance/apps/projects/documents/{document_id}`) in the Claude API's Compliance API. `content` holds the text content of the document, and `filename` holds the document's filename. This excerpt of a response shows both:

```json
{
  "content": "# Design notes\n\n- Item one\n- Item two\n",
  "filename": "design-notes.txt"
}
```